The **Sessions** tab in the Claude for Government web portal is the first place to act on an unrecognized session: sign it out right away. Selecting **Sign out *N* other sessions** clears everything except the current session, for users who want to be certain. If the unknown session reappears afterward, or anything else in the list looks wrong, report it to the organization's administrator, who can investigate through the agency's identity system.